The workspace administrator at a design agency keeps a weekly note of who joined the company's Claude organization, who left and who was given different permissions. She compares member lists by hand every Friday and expects that automating it will take three separate queries.

One activity type in the Claude Compliance API feed covers all three cases. `claude_user_role_updated` is recorded when a user's role within the organization was changed, when the user was added to the organization, or when the user was removed from it.

```http
GET /v1/compliance/activities?activity_types[]=claude_user_role_updated
```

The affected person is identified by two required fields, `user_email` and `user_id`, so her note can show the email address and key on the ID. A page can hold fewer activities than `limit` while `has_more` is `true`, so she should keep paging until it is `false`.